**Authenticating a self-hosted worker against the AWS endpoint**

A Console-generated environment key, the usual credential for a self-hosted Claude Managed Agents (beta) worker, fails against the endpoint of Claude Platform on AWS. Self-hosted environments do run on that platform, but the worker signs in another way: AWS IAM using SigV4, or an AWS-Console-generated API key. For permissions, give the worker's principal the managed policy named `AnthropicSelfHostedEnvironmentAccess`.